`disableWindowsBashCommandSplit` is a managed setting for Windows, listed among the additions in Claude Code 2.1.335. On Pro and Max plans, setting it to `true` keeps Bash commands in one argument, which serves tools that match command lines. The trade-off is that long commands may fail. The setting is noted as applying to v2.1.319 or later.